**Two errors, two origins: reading async tool failures**

Async tools on the Claude Messages API let an application mark a slow tool call as running (a `tool_result` with `status: "running"`) and send a *late result*, meaning a further result for the same call, afterwards. Claude pauses by calling the wait tool. Two early failures look related but come from different places.

**`Error: Tool 'wait' not found`**

The SDK's tool runner produces this kind of message. It doesn't support async tools, so it treats Claude's `wait` call as a call to an unknown tool and answers with its usual error. The functions it runs also have no means of returning a running result. The remedy is to write the tool loop yourself against the Messages API.

**A 400 error on a request with the wait tool, a running result or a late result**

This one comes from the API. Check these two causes:

1. *The model is too old.* Support begins with Claude Opus 4.8 and extends to newer models. In the Opus line that means `claude-opus-4-8`, `claude-opus-5`, `claude-opus-5-5` and `claude-opus-5-6`. The Sonnet models are `claude-sonnet-5`, `claude-sonnet-5-5` and `claude-sonnet-5-6`, and the Haiku model is `claude-haiku-5-5`. Several Fable and Mythos models qualify as well.
2. *The organization has HIPAA readiness enabled.* Async tools aren't available to it, so switching models won't help.

The model cause can be ruled out before any message is sent. On the Claude API, the Models API reports `capabilities.async_tools.supported` for a model. Read that value in code, especially for a model that is newer than the ones named here.